**Where are plugins in the Compliance API? I can't find an endpoint for them.**

You won't find one, because a Claude Enterprise organization's plugins and plugin marketplaces are part of the Plugins API, which sits inside Anthropic's Admin API. The Compliance API doesn't own them. Your existing credential may still do the job, though. As long as the Compliance API is turned on, a Compliance Access Key (the `sk-ant-api01-...` key type used for the Compliance API) can call the read endpoints of the Plugins API directly. The key needs the `read:compliance_org_data` scope, which is the same scope used to list organizations and read their effective settings. Point your requests at the Plugins API and authenticate with that key.